`interrupted` is the `result` that a `span.outcome_evaluation_end` event carries in Claude Managed Agents (beta) when a session is interrupted while an outcome (a rubric-graded end result) is active. The grader does not have to have begun evaluating for this event to be emitted, so it can arrive with no matching start event. In the case where no `outcome_evaluation_start` fired before the interrupt, the event's `outcome_evaluation_start_id` field is an empty string.